The same Claude Tag Bundle can be detached from the Slack defaults (Claude Tag's **Slack** page in claude.ai) but not from a workspace. Location decides the result. On a channel, group direct message, or workspace, manual attaching and detaching fail, and the Bundle can't be deleted while attached there. Elsewhere, attaching and detaching go through. Claude Tag read-only mode applies these rules to every Bundle except the on-call Bundle and a channel's own Bundle. The related Claude Tag API is a beta available only to Claude Enterprise organizations.